Serious review findings should go to a lead, while minor ones can be dismissed by any developer. That is the policy Gabriel, a platform administrator, has been tracking by hand in chat.

Claude Approvals expresses it in `.claude/approvals.yml`. A finding is a review thread that a classifier reports, and the `findings` key says who may close one. Its `resolution` value can be a list of `{ if, from }` sets, where each `if` condition can read `finding/severity`:

```yaml
# on a rule with no if, beside verdict
    findings:
      resolution:
        - { if: "finding/severity >= high", from: acme/leads }
        - { from: humans }
```

When the conditions read only `finding/severity`, the first set whose condition is true decides. End the list with a set that omits the `if` key. Listed users can close findings with nothing fixed, so Gabriel should weigh how wide that last set is.